Server-side fallback, the Claude API beta that retries refused requests on another model, leaves some attempts unbilled. An attempt that declined before producing any output is charged only when its refusal category is one of the billed categories. An attempt that couldn't start is not charged. Neither is one skipped by sticky routing, the behavior that skips the first model on later turns when the request keeps `fallbacks`.